At run time, a workload identified by SPIRE gets Claude API access by sending its signed JSON Web Token, called a JWT-SVID, to Anthropic's token-exchange endpoint. Two objects have to exist beforehand. One is a federation issuer registered with the trust domain's OIDC discovery URL, and the other is a federation rule matching the workload's SPIFFE ID (`spiffe://<trust-domain>/<path>`). The Anthropic feature made up of this issuer, rule and exchange flow is Workload Identity Federation.